An esports league uses an agent on the Claude API to manage brackets. Disqualifying a team draws four wishes from the organizers. They want to catch the action before it runs, have a referee sign off, display a bracket preview, and keep a record of which team was removed and why. Today the action is a script run through bash, and all that the code sees is a line of shell text.

Making disqualification a dedicated tool serves all four wishes. A dedicated tool gives the harness, the developer's code that handles Claude's tool calls, a hook for that one action with typed arguments such as team and reason. Through those arguments the harness can:

- **intercept** the call before it executes,
- **gate** it on the referee's approval,
- **render** it as a bracket preview,
- **audit** it by logging the arguments.